A site reliability engineer is paged after a security fix ships: the vulnerability is gone, but her service can no longer talk to two others. She asks whether this is a known way for generated fixes to go wrong. Anthropic's guide "Using LLMs to secure source code" (May 27, 2026), on securing code with Claude Opus, quotes one team describing exactly this as its most common patch failure: "The recommended patches tend to be as restrictive as possible, to the point that they would break connections with other services. It would address the issue, but break the dependencies that allow the service to work in the first place." Among the checks the guide recommends, confirming that the original test suite still passes is the one meant to catch broken or over-restrictive patches.